# Briefing for administrators: limits that moved in third-party deployments of Claude Desktop v6.6395.0

Three limits changed for third-party deployments when Claude Desktop v6.6395.0 shipped on 2026-11-17. One became easier to reach, and two were relaxed.

**Tokens: the same number is used up faster.** `inferenceMaxTokensPerWindow` sets a token limit. The release added two things to the count: Auto mode's built-in safety check and requests that were stopped. Settings > Usage includes them in its figures as well. People reach the limit sooner, and those who work in Auto mode notice it most. An administrator who chose a value before this release may want to review it.

**Exports: up to 20 GB.** An export, controlled by `claudeAiImport.exportEnabled`, previously had 100 MB limits on project files, attached files and output files. Those limits were removed. The ceiling became 20 GB of files, matching the most that an import accepts. Exports also became more tolerant of read failures: a file or sub-folder that can't be read no longer takes all of a project's files out of the export.

**Downloads from remote machines: a looser unset value.** `remoteFileDownloads`, a beta key, covers files from SSH hosts and WSL in Code. Left unset, it began allowing every file type except blocked ones. Whether that looser behavior reaches your people depends on how they are managed:

- It remains `limited` with device policy for the app, a configuration server, Admin Console or managed Claude Code settings.
- It doesn't remain `limited` with a script-installed file, so set `limited` in that file.